**Tool search with `defer_loading`: the size threshold**

Tool search is a Claude API feature that, used with `defer_loading` on rarely-used tools, loads a tool's definition only when it is needed. It starts to pay once the tool schemas in a request run past roughly 10K tokens, a size that MCP servers reach fast. With less schema text than that, the search step is overhead. Deferral can also add discovery turns, so a smaller prefix should be validated against the project's eval instead of being assumed cheaper.